# How to Start a /policy-drafting Run

These are the opening moves of the `policy-drafting` skill in the employment-legal plugin of Anthropic's anthropics/claude-for-legal repository.

**1. Name the topic.** Run `/policy-drafting` with a topic such as 'PTO', 'remote work' or 'parental leave'. The skill is also meant to apply when someone says "we need a policy on" something, asks to "draft a [topic] policy" or "update our [topic] policy", or points out a policy gap. It produces an employment policy with state supplements where the law varies across the company's footprint of states and countries.

**2. Expect the configuration to load first.** The skill directs Claude to read the jurisdictional footprint and the handbook's location and format from this file:

```
~/.claude/plugins/config/claude-for-legal/employment-legal/CLAUDE.md
```

**3. Settle the matter context.** Claude checks `## Matter workspaces` in the practice-level CLAUDE.md. When `Enabled` is `✗`, the default for in-house users, only practice-level context is used. When workspaces are enabled and no matter is active, Claude asks you to say `practice-level` or run:

```
/employment-legal:matter-workspace switch <slug>
```

The active matter's `matter.md` then supplies context and overrides, and outputs are written to `~/.claude/plugins/config/claude-for-legal/employment-legal/matters/<matter-slug>/`. Files from other matters stay unread unless `Cross-matter context` is `on`.

**4. Answer the scoping questions.** Scoping is the first of five workflow steps. Claude establishes what the policy is for, why it is needed now (a legal requirement, an incident, growth or a noticed gap) and whom it covers (all employees, certain roles or certain locations).

The four remaining steps are the jurisdictional scan, the core policy draft, the state supplements and the cross-check.